**One recovery function for two different calls**

A solar installer's developer wrote a single helper that reruns any upload whose outcome is unclear. It handles both the first publish of a site-survey plugin and every later update.

The Plugins API on Claude Platform needs a separate check for each endpoint. After a failed Create a plugin request, send the create again and read the response. A marketplace normally holds only one plugin with a given name, so the answer shows whether the first attempt stored anything.

After a failed Create a version request, read before you write. List the plugin's versions and compare them with the `latest_version_id` that you recorded before uploading. Resending blindly can store the same files twice, because no endpoint accepts an `Idempotency-Key`, and a single version cannot be deleted. The helper should branch on which endpoint failed.